An ID with the wrong shape and an ID that simply matches nothing fail differently on the Claude Compliance API session endpoints. When the value is properly formed but no readable session matches, the response is a 404 such as `Local session not found.` or `Remote session not found.` A badly formed value gets 400 Bad Request instead. The expected forms are `cse_` for remote (cloud) sessions and `clls_` for local sessions on users' machines.